**How to review the tools that call external services in a Python MCP server**

Many tools in an MCP (Model Context Protocol) server reach out over the network. The quality checklist in the Python guide of the mcp-builder skill, published in Anthropic's anthropics/skills repository, has several items that bear on those tools. They can be reviewed in this order.

1. **Confirm that the code is asynchronous.** Every network operation uses async/await, and every async function is declared with `async def`. HTTP clients follow async patterns with proper context managers. The guide's best practices name `async with` for resources that need cleanup.

2. **Find each external call and its error handling.** The checklist requires handling for all external calls, with no exceptions listed. Elsewhere the guide advises specific exception types such as `httpx.HTTPStatusError` in place of a generic `Exception`.

3. **Read the error messages.** They should be clear, actionable and educational.

4. **Consider the size of the results.** Pagination, which returns results in pages, should be implemented where applicable. Filtering options should be offered when a result set could be large.

5. **Compare similar tools.** Operations that resemble one another should have consistent return types, and their outputs should be properly validated and formatted.

6. **Look for repetition.** Common functionality belongs in reusable functions. The guide names pagination, filtering, field selection and formatting as operations that tools should share.